Regional bird surveys run to many screens, and a birding app's developer wants Claude to discard irrelevant parts before reading. She hunts for an on/off flag and wonders whether a code sandbox must be added too.

What she wants is dynamic filtering in the web fetch tool, where Claude writes and runs code to filter fetched content before it enters context. The tool version enables it: `web_fetch_20260209` or anything later. In a Python SDK call to the Claude Messages API, the argument looks like this:

```python
tools=[{"type": "web_fetch_20260318", "name": "web_fetch"}]
```

The filtering runs on the code execution tool, which the API enables by itself for that request, so it needs no entry in `tools`. Dynamic filtering works with Claude 4.6 and later models and Claude Mythos Preview. Microsoft Foundry deployments hosted on Azure support only `web_fetch_20250910`, which lacks it.